**Troubleshooting: "I finished the first lesson and still haven't learned how to prompt"**

*Applies to:* the Claude Academy course "AI Fluency for Creative Work."

**Symptom.** A creator begins the course expecting advice on wording prompts, the instructions written to an AI. The first lesson instead discusses the course's stance on AI, the concerns that creators hold, and the learner's own starting position.

**Cause.** The course places its work upstream of prompting. It holds that once a creator sits down to write a prompt, the important decisions have already been made, so its attention goes to those earlier decisions.

**What to do.**

- Continue to the second lesson, where the first analytical tool appears. It is called the Creative Value Lens, and it provides vocabulary for describing what your work is for.
- Expect the tools to arrive one at a time. The course is built in stages, with each stage adding a tool to those that came before.
- Have your own creative work in mind as you go, since that is the material on which the tools are meant to be used.

**Example.** A photographer wants to know what to type to get help with a portrait series. The course would have him first find words for what the series is for, using the Creative Value Lens. He then continues through the later stages, whose tools help him determine whether and how AI belongs in that work.